**`user_profile_billing_not_authorized`: profile and credential requirements**

`user_profile_billing_not_authorized` is a Claude API `403` in Claude Platform OAuth linked billing (beta). It means that no connection lets the request bill the user profile that it names, and the response omits the reason. Inspect the request first. It has to name the profile that the customer linked, and authenticate either as the operator service account of the app they linked through or with that connection's access token. Another of your apps' service accounts is refused if the customer hasn't linked through that app. A new connection won't fix a wrong request.